A support lead scanning a spreadsheet of her team's claude.ai conversations spots several rows with no title and no tags. She assumes the export script dropped data and files a bug with the developer who wrote it.

The script may be fine. It reads from the Compliance API's List chats endpoint, `GET /v1/compliance/apps/chats`, where each chat has a `deleted_at` field, a date-time string or null. For a deleted chat, `deleted_at` holds the deletion timestamp. When it is set, both the chat's `name` and its `tags` map come back empty.

The developer can add `deleted_at` as a column and label rows as deleted when it is not null, identifying them by `id` since the name is blank. Empty tags alone don't prove deletion, because `tags` is also empty in other cases, such as while a chat is in a project.